In the S&P Global funding-digest skill, each stat card (one of the four large-number callouts in the top row of its funding recap slide) has an `F5F5F5` fill and a thin `D0D0D0` border, with no shadow and no color fill. The cards stay fully monochrome with one exception. If a stat is surprising or extreme, for example 3x normal volume or a record deal, a small colored dot or underline may be placed next to that single number.